# Pins and defaults for Claude artifacts in the Compliance API activity feed

The Compliance API endpoint `GET /v1/compliance/activities` returns a paginated list of activities for the authenticated tenant. Three of its activity types describe how an organization promotes particular artifacts to its members.

**Organization pins.** The activity `claude_artifact_organization_pin_updated` (object `ClaudeArtifactOrganizationPinUpdated`) appears when an artifact is pinned so that members see it first among the organization's shared artifacts, and again when that pin is removed. Its `action` is `"pinned"`, `"unpinned"` or `"unspecified"`, and `claude_artifact_id` holds the tagged ID of the artifact affected. A pin can target one group, in which case the optional `group_id` carries that group's tagged ID. A pin for the whole organization has no `group_id`.

**Type pins.** A different activity, `claude_artifact_type_pin_updated` (`ClaudeArtifactTypePinUpdated`), covers pinning for an artifact type. A design system pinned so that every member sees it in their picker is an example. The `action` values are the same three, and `type_claude_artifact_id` names the published artifact that defines the template the pin belongs to.

**Type defaults.** When an organization's default artifact for a type, such as its default design system, is set or cleared, the feed records `claude_artifact_type_default_updated` (`ClaudeArtifactTypeDefaultUpdated`). Here `action` is `"cleared"`, `"set"` or `"unspecified"`, and `scope` is `"org"` or `"unspecified"`.

Neither kind of pin changes who can open the artifact, so a pin activity is not evidence of an access change. The type pin and type default activities each name two artifacts, and neither of those artifacts is itself modified by the action.